An IT administrator at a school district, Deshawn, runs several Model Context Protocol (MCP) servers. A colleague asks him to schedule the move to handshake-free operation as a routine patch, assuming that existing clients will carry on without noticing.

That assumption is unsafe. MCP proposal SEP-2575, "Make MCP Stateless" (created 2025-06-18, status Final), does attempt to preserve existing functionality and use cases, but it describes itself as a fundamental, backward-incompatible change. It removes the `initialize` handshake, the opening exchange that established session state between client and server, and so it requires a new version of the protocol.

Deshawn should treat the work as a protocol version migration and find out which versions each client and server supports. A server MAY keep implementing `initialize` for legacy clients alongside the new stateless RPCs. For binding requirements he consults the current MCP specification, since the SEP is preserved as a historical record.